A tabletop gaming companion app answers rules disputes from one rulebook PDF. Its developer wants to hand the book over once and then simply point to it. With the Claude API, the Files API does this in two steps in the Python SDK: `client.files.upload` takes a tuple of file name, open binary file and MIME type, and the returned `id` goes into a `document` block whose source type is `file`.

```python
import anthropic

client = anthropic.Anthropic()

with open("/path/to/document.pdf", "rb") as f:
    file_upload = client.files.upload(file=("document.pdf", f, "application/pdf"))

message = client.messages.create(
    model="claude-opus-5-6",
    max_tokens=1024,
    messages=[{
        "role": "user",
        "content": [
            {"type": "document", "source": {"type": "file", "file_id": file_upload.id}},
            {"type": "text", "text": "How are ties resolved?"},
        ],
    }],
)
print(message.content)
```

Amazon Bedrock and Google managed Claude Models on Google Cloud take base64 sources only, and Microsoft Foundry requires a Hosted on Anthropic deployment for `file_id`.